**Logging `request-id` from Java. How?**

*I get a `Message` from `client.messages().create(params)` and want the `request-id` header next to it in my logs.*

Switch the call to a raw response, which gives you access to that response header. In the Anthropic Java SDK, insert `withRawResponse()` before `create`. The result is an `HttpResponseFor<Message>`, from the `com.anthropic.core.http` package, and its `requestId()` method returns the header:

```java
import com.anthropic.core.http.HttpResponseFor;
import com.anthropic.models.messages.Message;
import java.util.Optional;

HttpResponseFor<Message> message = client.messages().withRawResponse().create(params);

Optional<String> requestId = message.requestId();
```

The value arrives as an `Optional<String>`, so unwrap it before writing your log line, for example with `requestId.orElse("none")`. Keep these IDs: when you report a request to Anthropic, include its ID in the report.